# Worked example: validating a click and testing it offline

A driver for `computer_toolset_20260801` (beta, Anthropic Python SDK) gets type-checked `input`, but the SDK does not inspect the values. This example adds a bounds check to `left_click`, which scales screenshot pixels to display pixels.

```py
from anthropic.tools import ToolError
from anthropic.tools.computer import BetaAbstractComputerToolset20260801, BetaToolsetCallContext
from anthropic.types.beta import BetaComputerLeftClickInput, BetaToolUseBlock

class MyDesktop(BetaAbstractComputerToolset20260801):
    def __init__(self, backend, scale, **options):
        super().__init__(**options)
        self.backend = backend
        self.scale = scale

    def left_click(self, context: BetaToolsetCallContext, input: BetaComputerLeftClickInput) -> None:
        x, y = (round(v * self.scale) for v in input.coordinate)
        if not (0 <= x < self.backend.width and 0 <= y < self.backend.height):
            raise ToolError("Coordinate is outside the display.")
        self.backend.click([x, y], input.text)
```

The method refuses an off-display point and does not clamp it. The same treatment suits a `duration`, `repeat` or `scroll_amount` that the backend should not honor.

The message is a fixed phrase on purpose. The model reads the text of a `ToolError`, or of any other exception a tool raises, with nothing redacted, and the run continues. An uncaught backend exception could therefore expose screen content, a host name or a session token.

No API request is needed to test this. Given an instance named `desktop`, hand a `BetaToolUseBlock` to `tool_result()`:

```py
ok = desktop.tool_result(BetaToolUseBlock(
    type="tool_use", id="toolu_1", toolset_name="computer",
    name="left_click", input={"coordinate": [640, 360]},
))
bad = desktop.tool_result(BetaToolUseBlock(
    type="tool_use", id="toolu_2", toolset_name="computer",
    name="left_click", input={"coordinate": [-5, 360]},
))
assert bad.get("is_error")
```

The second call fails the check and comes back as an `is_error` result.

A `ToolsetUsageError` follows other rules. It points to a mistake in your code or options, and it propagates and stops the run where a `ToolError` would let it continue.